Grafana (self-hosted), a plugin for Claude Code, includes tool categories named Alerting, Incidents, OnCall, Navigation and Annotations. The Alerting tools manage rules and contact points. The Incidents tools cover incident creation and activity tracking. The OnCall tools give visibility into schedules and shifts. The Navigation tools provide deep linking, and the Annotations tools handle CRUD (create, read, update, delete) and tag management.